A `User` turn, specifically the first one in the conversation, holds most of the prompt for a customer support agent built on the Claude API. Company background and product information belong there, because Claude works best with the bulk of its prompt content in that position. Role prompting, the short description of who Claude is and what job it does, is the only exception and goes in the system prompt. For a car insurer, the assistant's persona becomes the system prompt, while coverage descriptions and business hours open the first `User` turn.